Halfway through porting a grant-application reviewer to AWS, a developer builds an HTTP endpoint that should be called when a review finishes. He also leaves placeholders for a quicker response setting and for a declared target result on each session.

These placeholders can't be filled on Claude Managed Agents on Amazon Bedrock (beta). Webhook notifications are not available, so nothing will call the endpoint. Fast mode and session outcomes are not available either, and Dreams is missing too.

The other Claude Managed Agents guides describe the Claude API, which is why those features appeared in his plan. Before following one of them for Amazon Bedrock, he checks what differs. AWS's page Claude Managed Agents preview availability and limitations has more on where the Amazon Bedrock API departs from the Anthropic-hosted service and what to use instead.